**Missing `Glob`, `Grep`, or task-tracking tools in Claude Code**

If `Glob` and `Grep` are absent from a Claude Code session on macOS, Linux, or WSL, the cause can be the default tool set, which leaves both out on those three platforms. That set is what the `--tools` flag gives you for the value `"default"`. The same flag, which restricts Claude's built-in tools, is also where you turn on task-tracking tools: opting in means naming them in the list you pass to `--tools`.